A project in the new unified Claude experience (Chat and Cowork unified, on Enterprise plans) takes its conversations with it when it is deleted. Deletion happens in one of two ways. The user can delete the project, or the project and all of its conversations can be inactive for the length of the project's retention period.